**Q: When would Claude Tag begin in "Always awake" if nobody has stored a reply mode?**

An on-call setup can cause it. If a Slack channel stores no reply mode and a person attached it to an on-call setup before Claude's first use there, the channel can start at `always_awake`. In that mode Claude reads the channel and replies when it can help, as under `automatic`, but it doesn't stop reading the channel on its own.

This starting point isn't guaranteed or fixed, because the person who attached the channel can pick another mode. For anyone reading channels through the Claude Tag API (beta, Claude Enterprise organizations only), it means a `null` in `reply_mode` doesn't rule out `always_awake`.